Turbooffice is a plugin in the Claude marketplace for people who manage real estate deals in TurboOffice. Once it is added to Claude, a user can work those deals from within Claude, including their offers, contracts, documents and tasks, and can see what each deal still needs. The plugin includes a connector, also named Turbooffice, that connects to turbooffice.ai.